The name of a docs page and the path of an API resource can differ in Claude Managed Agents. The page called `scheduled-deployments` describes a resource served at `/v1/deployments`. A failed path is therefore not proof that a feature is absent, and the live docs should be consulted for the exact resource path first. The launch-your-agent skill for Claude Code gives this advice, with that example, for a 404 on a path.